**Signing in to the Claude Office add-in with a Google account**

A Google account is the sign-in for the Claude add-in in Excel, PowerPoint, Word, or Outlook when the organization serves Claude from Google Cloud Vertex AI without a gateway. The account has to be one that the admin authorized through the Google OAuth client created at setup time. After the user authenticates, requests go from the add-in straight to Vertex AI. In Claude for Microsoft 365 this path is named Vertex AI direct.